### When a `policyHelper` refresh fails

A `policyHelper`, the executable that computes Claude Code's managed settings, can be re-run in the background on the interval set by `refreshIntervalMs`. If one of these refreshes fails, Claude Code keeps the last successful policy in effect. The `/status` command shows the failing refresh and its reason until a refresh succeeds. Every refresh is subject to the same `timeoutMs` limit and the same failure rules as the startup run.